Nobody on a nonprofit's data team remembers deleting a connection, yet the log says one vanished and another appeared seconds apart. Elsewhere, key-change entries keep arriving that nobody triggered by hand.

Both patterns come from OAuth credentials in Claude Tag, whose API is in beta for Claude Enterprise organizations only, and the Activity Feed treats the two types differently.

For an `oauth2_authorization_code` credential, a sign-in or automatic renewal records `ccr_agent_proxy_credential_rotated`. The credential keeps its `id`, and the event has no Bundle ID, so code that expects `profile_id` must handle its absence.

For an `mcp_oauth` credential, a sign-in is logged as one credential created and another deleted. The team's create-and-delete pair is consistent with someone signing in again, so check for that before treating the deletion as a lost connection.